**A `cd` that still counts three commands later**

Claude might request `cd build`, then two other commands, then `ls`, expecting the listing to show the contents of `build`. That works when the application sends all four commands to the same running bash process instead of launching a fresh shell each time. Reusing one process preserves the current directory along with environment variables, and files made earlier are still available. This persistent session is what the Claude API bash tool, `bash_20250124`, expects the application to maintain.